Kenji sells handmade candles online and has two questions: whether the business is growing, and what he should be posting about. Anthropic's Small Business plugin has a skill for each, with separate connector requirements. Connectors link Claude to tools such as his shop or payment processor.

`growth-pulse` needs HubSpot plus one revenue source for its connected path. Its optional connectors are Mailchimp, PayPal, Shopify, Square, Stripe and TikTok Ads. If Kenji has no HubSpot account, he supplies CSV exports instead.

`content-strategy` has a different gate: QuickBooks or PayPal. Shopify and Square are optional, and the fallback is a sales CSV. So if he takes payments through PayPal, `content-strategy` can run connected right away, while `growth-pulse` works from exported files until HubSpot is linked.